**Q: The system message in a deployment's initial events can include images or PDFs like the user message can, right? I'm reading it through Terraform's `anthropic_beta_deployments`.**

No, it is text-only. In the Anthropic Terraform provider's `anthropic_beta_deployments` data source, `items.initial_events.system_message.content` is a list of system content blocks to append, and the only block attribute is `text`. That `text` attribute holds a nested string, also named `text`, with the actual text content, so the full path repeats the word:

```
items.initial_events.system_message.content.text.text
```

Documents and images appear on the other side of the schema. The `user_message.content` list under the same `initial_events` attribute has `document`, `image` and `text` block types, while `system_message.content` has text alone.